Model switching in the middle of a Claude API conversation breaks the prompt cache, since each model keeps separate caches. When the switch is wanted regardless, it belongs at a point where the cache is already going to break. There are two such points: between conversations, and on the first request after a compaction. The request that triggers the compaction is not one of them. A top-level `effort` change should be scheduled by the same rule.